Approved criteria, meaning a platform's own Enterprise Frontier Safeguards (EFS) eligibility criteria that Anthropic signed off on in writing, set the order of checks during customer onboarding. The platform applies them ahead of anything else and records three items: the criteria, the date and the result. A customer who falls short isn't ruled out at that point, because the platform then also looks at Anthropic's eligibility list. This order holds only for platforms that have Anthropic's written approval.